Priya leads the platform team at a logistics company whose engineers use an AI coding tool through the company's Google Cloud account. She wants one place, run by her own team, from which to manage that whole deployment.

The Claude apps gateway is built for this job. It is a self-hosted control plane, meaning a management layer that the organization runs itself, for running Claude Code on Amazon Bedrock, Google Cloud, or Microsoft Foundry. Since Google Cloud is one of those three providers, Priya's team can host the gateway and manage its Claude Code deployment on the cloud provider it already uses. A company on Amazon Bedrock or Microsoft Foundry could take the same approach. The gateway runs as a single stateless container on Linux with a PostgreSQL database behind it.